Missing a statute of limitations (SOL) cutoff is, according to Anthropic's litigation-legal plugin, the failure that ends a solo lawyer's career. For that reason, SOL tracking takes the place for solo users that the "materiality / reserve trigger" holds for in-house counsel. Claude asks the solo lawyer how cutoffs are followed across all active matters and records "whatever's real," whether that turns out to be memory, a paper docket, a calendar or case-management software. The question belongs to the solo path of the `/cold-start-interview` skill in the claude-for-legal repository.